**How to Brief Claude Code on a Sales Digest, Following Adam Ward's Method**

Anthropic field marketer Adam Ward built a weekly digest for account executives with Claude Code and described the setup in August 2026. His steps, in order:

1. **State your role.** Ward opens with a prompt saying that he is not technical but has a specific challenge. He asks Claude to treat him as a product manager who deeply understands the business problem and to work with him step by step.

2. **Supply the business context.** Because he thinks out loud, he often records himself talking through the problem and hands Claude the transcript.

3. **Describe the goal.** His was a weekly Slack message to each rep covering what was happening in marketing and how it would help that rep's customers.

4. **Write a sample of the finished product.** Ward drafted a fake weekly update as a template for Claude to work towards. Knowing that reps are action-oriented, he led with a "top three things for the week" list of items to share with customers, such as upcoming events or recent content.

5. **Give managers their own format.** A second template covered manager roll-ups, since managers typically want a holistic view of the team rather than just individual accounts.

6. **Connect the data, starting simple.** Ward linked Claude to BigQuery via MCP. BigQuery serves as the Anthropic marketing team's source of truth and offers insights into data from HubSpot, Clay, and Salesforce. He began only with the single source of truth for events and webinars.

7. **Add what makes each message personal.** Claude pulled each rep's territory from the CRM, along with relevant account updates posted in Slack, and parsed that information together with the events data.